The account you administer the Claude Console with may not be the one you chose for testing **Continue with Claude** (beta). In that case you need a link to open as the other account. After deploying your changes to the listing's authorization server, go to the OAuth app's **Settings** tab, locate the connector under **Connectors**, and pick **Copy test link** from its row's menu. If the Console account is itself the tester, skip the link and click **Test sign-in** on that row.